A Mac user who sees a security warning looks at System Preferences > Security & Privacy, while someone on Windows or Linux confirms that Claude Desktop is allowed to access the directories it requires. People in an enterprise environment have one more thing to confirm, which is that organizational policy has the feature enabled. These are the remedies for permission or security errors with Claude Desktop's desktop extensions, the single-click packages for local Model Context Protocol (MCP) servers.